Correction narration is the habit of announcing fixes to something said earlier, and Claude Opus 5 does it more than prior models. In a user-facing product this can be undesirable. A prompt instruction restricts it to the corrections that matter to the user:

```text
Only correct an earlier statement when the error would change the user's code, conclusions, or decisions. State corrections plainly and briefly, then continue the task. For slips that change nothing for the user, make the fix and move on without noting it.
```